Polling the developer's back end for a login result is unsafe for a desktop, mobile or CLI app that accepts Claude accounts, and so is any other way of getting the result from there, since another person could sign in as the user. The login itself, in signing in with Claude (beta), sends the user to Claude, trades the returned code for an ID token, and finds or creates the account. It starts from the Claude sign-in button on the login page.